**Still getting a refusal with fallbacks enabled**

*Okay, I'm confused. I added `fallbacks: [{ model: "claude-opus-4-8" }]` to my `claude-fable-5-2` request, and the final response still says `stop_reason: "refusal"`. Did the fallback get ignored? I thought it guaranteed an answer.*

It doesn't guarantee one. The Claude API's server-side `fallbacks` parameter (beta) re-runs a declined request on the fallback model inside the same call, but that model can refuse as well. When a request uses `fallbacks` and the final response has `stop_reason: "refusal"`, the whole chain refused. Keep a refusal branch in your code even with fallbacks on. With the TypeScript SDK, on the response from `client.beta.messages.create`:

```typescript
if (response.stop_reason === "refusal" && response.stop_details) {
  console.log(`Whole chain refused: ${response.stop_details.explanation}`);
}
```